A developer at a tutoring company writes an alert for repeated failed logins in one regional organization, which is linked to a parent organization. He needs to know which login events that region can see.

The Compliance API Activity Feed records sign-ins once for the parent organization and places copies in linked organizations. Successful sign-ins and sign-outs go to the organizations the member belongs to. Those types are `sso_login_succeeded`, `magic_link_login_succeeded`, `social_login_succeeded`, and `user_logged_out`.

Failures follow an email match: `sso_login_failed` and `magic_link_login_failed` are copied to the organizations of whichever member has that email address. His alert can call `GET /v1/compliance/activities` with a key restricted to the regional organization and count those two failure types. The key needs the `read:compliance_activities` scope.